To learn from Python code what state a single Amazon S3 bucket is in under the Enterprise Frontier Safeguards beta, request that bucket by its storage ID over the Admin API. The example uses the ID `estrg_01SDCCSbTxrXDpWc1phhtcfK`, and the answer is found in `storage.status.type`. The method that returns this customer-owned storage record is `retrieve`, under `client.beta.organization.external_storage`.

```python
client = anthropic.Anthropic()
storage = client.beta.organization.external_storage.retrieve("estrg_01SDCCSbTxrXDpWc1phhtcfK")
print(storage.status.type)
```